# Test planning: loud and silent behavior on Claude Platform

Some platform rules reject a request outright, while others let it through with a different result. A test suite needs a different approach for each. Four November 2026 changes illustrate the split.

## Rejections

**Advisor pairing.** In the advisor tool, an executor model works with an advisor model. From their November 9, 2026 launch, Claude Fable 5.2 and Claude Mythos 5.2 acting as executors took only `claude-fable-5-2` or `claude-mythos-5-2` as the advisor. Naming any other advisor returned a 400 error, a breaking change from Claude Fable 5.1. One request for each configured pair exposes the problem.

**Network origin.** The Claude Console's IP allowlist, in beta from November 5, 2026, refused requests to covered services from unlisted addresses, limiting where a leaked API key could be used. It held up to 1,000 IPv4 or IPv6 addresses or CIDR ranges per organization. Test from every network that the application calls from.

## No error to catch

**Thinking blocks.** No other model read thinking blocks written by Claude Fable 5.2 or Claude Mythos 5.2, so the API dropped them on a model switch without an error. This also differed from Claude Fable 5.1. The blocks worked only in the producing account or a linked one. Review any routing code that changes models mid-conversation.

**Text watermark.** As announced on November 3, 2026, Claude Mythos 5, Claude Opus 4.7, and Claude Sonnet 4.6 text carried Anthropic's text watermark on supported platforms. On Claude Sonnet 4.6, setting `temperature`, `top_p`, or `top_k` to a non-default value meant the text might not carry it. Inspect request parameters to find those cases.